Claude Haiku 5.5, whose model ID is `claude-haiku-5-5`, is a prerequisite for risk detection in self-hosted Claude Managed Agents. Risk detection is the feature that reviews the agents you choose and reports risks found in their recent sessions. Your server has an inference credential for your inference provider, and that credential must be able to call `claude-haiku-5-5` before you turn the feature on. What each provider needs for this is described in the risk detection availability details.